**Why past reasoning may or may not appear in a Claude API input bill**

In a multi-turn conversation on the Claude API, reasoning from previous turns is charged as input only when it is still in the context. Anything that the API has stripped or dropped costs nothing. To estimate this part of a bill, a developer needs to know which Claude model handles the conversation, since models differ in what they retain. The items being retained or removed are the earlier thinking blocks, produced by Claude's thinking feature.